A developer investigating why a Claude Managed Agents tool call never came up for approval should check whether the server refused it first. Under `permission_policy: { type: 'auto' }`, the server can deny a call itself, and such a call never becomes a candidate for `user.tool_confirmation`. Attempting to confirm it produces a 400. The tool-use event shows `evaluated_permission === 'deny'`, and the explanation is either `'high_risk'` or `'indeterminate'`. That explanation is stored in the field `evaluation.evaluated_permission.reason_code`.